Suppose your team wrote a valid response file 20 minutes ago, and a message now says Anthropic has found no valid response to that Safety Case, an investigation request in Enterprise Frontier Safeguards (beta). Anthropic's example of such a message says to ignore it when a valid file was written in the last hour. Otherwise, review the case named in `case_ids` and write the file before the `respond_by` time. This is a Safety Notice whose `kind.type` is `response_requested`.